**Annotated commands: four lines worth keeping beside Claude Code**

Three of these lines invoke the `claude-api` skill, and one prepares Claude Code to run it.

```text
claude update
```

This upgrades Claude Code. Run it before the security check below, which needs a current version.

```text
/claude-api managed-agents-secure
```

Use this on an agent that already exists in Claude Managed Agents (beta). The subcommand comes with the skill bundled in Claude Code and compares the agent's settings with the guide "Secure your Managed Agents deployment". Append the agent's ID, or answer when the skill requests it. Access to the agent goes through the `ant` CLI, which has to be set up for that agent's workspace beforehand. No fix is applied. The output gives a recommended value for each setting that should change, raises the questions that you alone can answer, and discloses what went unread.

```text
/claude-api managed-agents-onboard
```

Reach for this one when there is no agent yet. It is the scaffolding counterpart: `managed-agents-onboard` produces a new Managed Agent setup, whereas `managed-agents-secure` only examines an existing one.

```text
/claude-api migrate this code base to the latest Claude Opus model and re-tune effort
```

Here the `migrate` subcommand receives two jobs in one sentence, a move to a newer model and a re-tuning of effort. Unlike the security check, a migration edits your code.